Sometimes a Model Context Protocol (MCP) server cannot finish a client's request, such as a tool call, until it sends a request of its own back to the client, for example an elicitation asking for more information. Handling that exchange with no shared storage layer across server instances and no stateful load balancer is the goal of the proposal created on 2026-02-03 as SEP-2322, Multi Round-Trip Requests. The proposal records the design as accepted, and later protocol changes are found in the current specification and changelog.